**`deploy-managed-agent.sh` in claude-for-legal**

`deploy-managed-agent.sh` is the deploy script for the Claude Managed Agent templates in Anthropic's anthropics/claude-for-legal repository. From the `managed-agent-cookbooks` directory it is run as follows, where `<slug>` names the template:

```
../scripts/deploy-managed-agent.sh <slug>
```

The script uploads skills, creates the leaf workers (the subagents that the orchestrating agent calls), and sends `POST /v1/agents` with the resolved config. Every template also comes with a `steering-examples.json` file and its own README, which covers that agent's security tier and handoffs.